**I ran `/code-review` with no arguments and it ignored commits I'd already pushed. Bug?**

Probably not; two documented cases in Claude Code skip such commits. First, outside a detected Graphite or git-town stack, a no-target `/code-review` on Claude Opus 5 at `medium` or `high` effort compares against your branch's upstream, so commits you already pushed there are left out. Second, on any other model or effort level, if you're in a fork with a remote named `upstream`, Claude Code v2.1.359 or later can compare against that remote and skip commits it already has.

To get the whole branch reviewed, name a target:

```text
/code-review main...my-feature
```